A bookkeeper asks Claude which report shows capital gains for tax filing. She plans to pass the answer to a colleague who will schedule the export, and that colleague works with identifiers rather than display names.

Under the tres-report-advisor skill in the TRES Finance plugin for Claude Code, Claude is told to include the report's `exportType` in every recommendation. The `exportType` is the report's identifier in the TRES MCP GraphQL API, returned by `availableReportTypes`. The stated purpose is that users can reference it in the API or in their automation setup. For this question the skill points to Realized Gains & Losses, whose API type is `EXTENDED_RAW_TRANSACTIONS`, so the bookkeeper receives the name and the identifier together and can forward both.